A PHP application that starts many Claude Managed Agents sessions does not need a new agent for each one. Agents are persistent and are referenced by ID, so a single agent serves all of those sessions. The ID to keep is the one that comes back from `$client->beta->agents->create`, and its destination is the `agent` argument of each subsequent `$client->beta->sessions->create` call.

```php
$agent = $client->beta->agents->create(
    name: 'Coding Assistant',
    model: 'claude-opus-5-6',
    system: 'You are a helpful coding assistant.',
);
$agentId = $agent->id; // store this and reuse it for every session
```